The code of a wedding-speech drafting app calls exactly one Claude model, a few hundred times a day. Yet the spending report its developer pulls lists several models and a volume that seems far too large.

Both oddities signal a mismatch. Unfiltered figures from the Usage and Cost Analytics API describe the whole organization, including Claude Code and Console use, rather than one application. The models and the order of magnitude should plausibly match the audited code.

He reconciles the report against an estimate made from the code, then narrows both `/v1/organizations/analytics/usage` and `/v1/organizations/analytics/cost` with `products[]`, adding `api_key_ids[]` or `workspace_ids[]` where the app has its own key or workspace:

```
GET /v1/organizations/analytics/usage
  ?group_by[]=model
  &products[]=messages_api
  &starting_at=<UTC midnight>
  &ending_at=<UTC midnight>
  &limit=1000
```

Because `products[]` omits rows with no product or a different one, he compares the result with the unfiltered total.